**Found this URL in an old script that nobody owns: `https://api.anthropic.com/v1/organizations/usage_report/claude_code`. What is it?**

That is the endpoint of the Claude Code Analytics Admin API. Its job is to track Claude Code usage, productivity metrics and developer activity across a whole organization. A request names one day in the `starting_at` query parameter and gets back daily aggregated metrics, such as sessions, lines of code, commits, pull requests, tool usage, token usage and estimated costs. Since the endpoint belongs to the Admin API, the script needs Admin API credentials, for example a Console Admin API key or an access token with the `org:admin` scope. It is available on the Claude API.